Preparing a Claude Team or Enterprise organization for the Clinical Trial Protocol Draft Generation skill includes a settings check that the organization owner performs ahead of uploading `clinical-trial-protocol-skill`. Searching for "Skills" inside Organization settings and clicking the first result leads to the relevant controls. There the owner confirms that two switches are on: the one for skills and the one for code execution.